In Kubernetes, the self-hosted Agent Proxy for Claude Code ends up acting as the node's IAM role under two conditions together: its pod lacks a role or any other AWS credentials, and instance metadata is reachable from the pod. A role that belongs to the pod avoids this, and it should be in place before the secrets file gets an `identity: aws_credentials` entry, which signs sessions' requests as the proxy's AWS identity. Attach the role through EKS Pod Identity or through IAM roles for service accounts (IRSA).